`phase_started_id` on `workflow_run.phase_ended` links a phase's end to its start, and Claude Managed Agents (beta) clients should rely on it in place of event position. Phases themselves are told apart by `id`, as names can repeat. Currently the `phases` list of a dynamic workflow run is complete and executes one phase at a time, in order, each at most once, but the API makes no such promise. A tracker should cope with an empty list, multiple phases open together, a started phase missing from the list, and listed phases that never begin.